The owner of a two-person online candle shop in Ohio is preparing new product copy and has no attorney on call. He would like more than one place to look for legal help.

The product-legal plugin in Anthropic's anthropics/claude-for-legal repository gives several during setup. For a user who picks the role "Non-lawyer without regular attorney access," its cold-start-interview skill first names the professional regulator's referral service, which in the US is the state bar. It then adds options by type of user. Small businesses can turn to local law school clinics and, in the US, SCORE mentors, who can point them in the right direction. Individuals can turn to legal aid organizations, which cover many practice areas. As a US small business, the shop owner can try a nearby law school clinic or a SCORE mentor.